# Delayed thinking summaries on Claude Opus 5.6 and Claude Sonnet 5.6

In the Claude API, a `thinking` block carries Claude's reasoning ahead of its answer. Setting `display` to `"summarized"` fills the block's `thinking` field with a summary of that reasoning. The timing of the summary depends on the model. Some models stream it while Claude thinks, but Claude Opus 5.6 and Claude Sonnet 5.6 deliver it late: each block's summary appears once the reasoning in that block has finished. A request cannot change this, because no setting turns on live summaries for these two models.

A streaming client sees the effect as a gap. After the thinking block opens, no text arrives for a while, and then the summary comes through in `thinking_delta` events. Only the summary is delayed. Everything else in the response, progress updates included, streams in the normal way.

The connection is not idle during the gap. While Claude thinks, the API sends events without text, for example `thinking_delta` events whose string is empty, and these hold the stream open. A client or proxy that gives up when text is slow should restart its timer on each event of any kind, or use a longer timeout.

Late delivery also means that an interrupted block never gets its summary. When a refusal, an error, or a limit such as `max_tokens` stops the reasoning on Claude Opus 5.6 or Claude Sonnet 5.6, the summary is absent from that block. Turning streaming off does not help, since non-streaming requests lose it in the same cases.